A newly formed privacy team has handled very few contract negotiations over data terms. Its lead worries that whatever she says during setup will later be read as firm policy.

The cold-start-interview skill in the privacy-legal plugin, part of Anthropic's claude-for-legal repository, tells Claude not to write a DPA playbook from generic positions. The playbook is the record of what a team will and won't agree to in a data processing agreement. If the team hasn't negotiated many DPAs, Claude is to say so in the config CLAUDE.md, the plugin's practice profile, using this marker:

```
[POSITIONS UNTESTED — this team hasn't negotiated many DPAs yet. Treat as starting points, not settled positions.]
```

The plugin's other skills read from that same file, so the warning stays beside the positions that it qualifies.